**MCP Registry `headers`: key-value map or list?**

A list. In an MCP Registry `server.json`, the `headers` property of a `remotes` entry (the entry that describes a remote endpoint) is an array of header objects, and the header's name goes in a `name` field instead of serving as an object key. The MCP documentation's example object carries four fields: `name`, `description`, `isRequired` and `isSecret`.

```json
"headers": [
  {
    "name": "X-API-Key",
    "description": "API key for authentication",
    "isRequired": true,
    "isSecret": true
  }
]
```

This differs from URL template `variables` in a `remotes` entry, which form an object keyed by variable name, such as `tenant_id`. The Registry is in preview, so breaking changes may occur before general availability.